A winery's web developer already has a Rust helper that returns `MessageCreateParams` for a tasting-note prompt. She now wants notes for the whole cellar in one submission and plans to reuse that helper for each bottle.

That helper produces the wrong type for the Message Batches API, which accepts many requests together. In the Anthropic Rust SDK, each request in a batch takes a `BatchCreateRequestParams`, not a `MessageCreateParams`. The helper should build the batch type, which has its own builder for the model, the messages and the token limit:

```rust
use anthropic::types::messages::batches::BatchCreateRequestParams;

let prompt = "Write a tasting note for a dry Riesling";
let params = BatchCreateRequestParams::builder()
    .model("claude-opus-5-6")
    .messages([MessageParam::user(prompt)])
    .max_tokens(16000)
    .build();
```

She builds one such `params` value per bottle. Each then goes into a `BatchCreateRequest`, together with a `custom_id`, before the batch is created.